**Why Claude might wait after a job has completed**

If Claude calls its `wait` tool for more output after an async tool call has ended, check whether the closing `tool_result` had any text. A `completed` result with no `content` is valid in the Claude API, yet Claude might respond to it by waiting. The case arises when a previous result with `status` `running` held the last output and nothing new remains to send. Close such a call with a final result that has brief text, for example `Job 12 has finished.`